Hana, a freelance developer, is building an integration for an event-planning agency whose staff bring helpers onto Zoom tasks and later take them off. She typed the permission names from memory and wants to check them before configuring the app.

Zoom Tasks calls these helpers collaborators, and their granular OAuth scopes (the permission strings an app requests per endpoint) do not follow one spelling. The granular scopes reference in the partner-built Zoom plugin for Claude, from anthropics/knowledge-work-plugins, lists them this way:

```
tasks:write:collaborators        Add collaborators to a task
tasks:delete:collaborator        Remove collaborator from task
tasks:read:list_collaborators    Get collaborators of a task
```

Adding uses the plural `collaborators`, removing uses the singular `collaborator`, and reading uses `list_collaborators`. Each scope is also available with an `:admin` suffix, such as `tasks:delete:collaborator:admin`. Hana copies each string exactly instead of deriving one from another.